**spire-controller-manager and registration entries**

spire-controller-manager, when it runs in a Kubernetes cluster, lets the cluster declare SPIRE registration entries through a custom resource named `ClusterSPIFFEID`. A registration entry maps a workload's runtime selectors to its SPIFFE ID, and any workload that reaches the Claude API through SPIRE-based Workload Identity Federation needs one. Declaring the resource takes the place of calling `spire-server entry create` directly. The option is tied to clusters that run the controller manager.